**Kostiantyn Vlasenko's Threads account**

Kostiantyn Vlasenko, the founder behind the iOS stress management app Respiro, said he actively ran an account on Threads. By his description, he used it to share what he was building, his experiments and Claude workflows, and to help others set up their own systems. He mentioned the account in the Claude Code Day Zero Questionnaire, the founder questions included in his May 1, 2026 profile in Anthropic's "Day zero: founder stories" series.